**If a customer gives us their encryption key six months after their EFS bucket goes live, does it retroactively cover everything already stored?**

No. With Enterprise Frontier Safeguards (EFS) on Claude Platform, a customer-held encryption key protects only data written after the key takes effect. Anything written earlier isn't covered by it.

Two related points often get mixed up. First, this key is not the bucket's key. They are separate, so setting up the customer's Amazon S3 or Google Cloud Storage bucket doesn't give you the customer-held key. Second, the key is optional: a customer can hold their own bucket without ever supplying one. EFS is in beta, and during the beta you should talk to your Anthropic account team before registering a customer's key.